**One of our customers has their own KMS key. How do I tie it to that customer in the Claude API, and can I reassign it afterward?**

Set `user_profile_id` when you call `POST /v1/organizations/external_keys`. A user profile represents one of your customers, and a customer's key should be bound to that customer's user profile.

```json
{
  "provider_config": {
    "type": "aws",
    "kms_arn": "arn:aws:kms:us-east-1:111122223333:key/abcd1234-5678-90ab-cdef-000011112222"
  },
  "user_profile_id": "uprof_01SDCCSbTxrXDpWc1phhtcfK"
}
```

Once bound, the key can only be attached to a Workspace that has the same user profile. Reassignment isn't possible, because the binding cannot be changed later. Check the profile ID before you send the request.